Rules disputes in a board-game companion app get settled in two calls: the first asks Claude for notes on the situation, and the second turns those notes into a ruling. The developer would like to drop to one call.

Thinking on Claude Platform covers the first step. It lets Claude reason through a problem before answering and keeps that work apart from the answer. The Messages API has it on by default. For a model where it starts off, the developer turns it on by setting the `thinking` field. Accepted values vary by model. This Python SDK call sets the field explicitly on Claude Opus 5.6:

```python
import anthropic

client = anthropic.Anthropic()

response = client.messages.create(
    model="claude-opus-5-6",
    max_tokens=16000,
    thinking={"type": "adaptive"},
    messages=[{"role": "user", "content": "Two players tie on points and one went first. The tiebreak goes to fewest turns taken. Who wins?"}],
)
```

All thinking is billed as output tokens, whether or not it is displayed.